The finance lead at an architecture firm, Mei, is tired of chasing managers to sign off on expenses. She imagines a message in Zoom chat that comes from an automated assistant rather than a person, with two choices a manager can simply click.

That is what the Zoom Chatbot API provides. According to the Zoom Plugin's API Selection Guide, it lets an application send messages as a bot, so they appear from the bot. They can be rich and interactive, with buttons, forms, dropdowns and images, and the bot handles user interactions via webhooks. The guide's approval example is close to Mei's idea:

```
Bot: "Expense Report: $500"
Branch: main
Requester: John
[Approve] [Reject]
```

Her developer would send the card as the bot and handle the manager's click through a webhook.